Treating the history purely as a list of IDs to skip misses one duty of a reconnecting client in Claude Managed Agents. A past tool call may have the evaluated permission `ask`, meaning it paused for a decision, and may show no confirmation and no result. Go code answers such a call the same way the normal stream loop does: ask a person or apply a rule, deny when unattended, and send the decision through `client.Beta.Sessions.Events.Send` as `OfUserToolConfirmation`.

```go
OfUserToolConfirmation: &anthropic.BetaManagedAgentsUserToolConfirmationEventParams{
    ToolUseID: current.ID,
    Result:    anthropic.BetaManagedAgentsUserToolConfirmationEventParamsResultDeny,
},
```